**Q: Which American leagues does Claude have scores for? College too, or only pro?**

Both are covered. Among US professional leagues, Claude can look up data for the NFL, NBA, NHL, MLB, WNBA and MLS. For US college sports, it covers NCAA football, NCAA men's basketball and NCAA women's basketball.

You can ask for current scores, standings, upcoming games or detailed game stats such as box scores and player stats. For example, you might ask for the WNBA standings or the result of a recent NCAA football game. Claude presents sports answers as text on every platform, with no visual widget.